# The Common Room Plugin: Scope and Structure

Common Room is one of the partner-built plugins in Anthropic's knowledge-work-plugins repository on GitHub, where it sits in the folder `partner-built/common-room`. Its subject is go-to-market (GTM) work. The workflows it covers are account research, contact research, call prep and follow-up, personalized outreach, prospecting, account and champion watchlists, contact actions, manager reporting, ROI attribution and weekly briefings.

The plugin links Claude to Common Room's MCP (Model Context Protocol) server and adds ten skills for the workflows that sales reps run most often. According to its README, every output rests on Common Room signal data of four kinds: 1st-party product signals, 2nd-party community signals, 3rd-party intent signals, and research from RoomieAI and Spark.

## Skills

A user starts a skill by describing the task in conversation, and Claude loads the matching one. Asking "which of our champions changed jobs" brings up `watchlist`, while "prep me for a 1:1 with [rep]" brings up `manager-report`. The ten skills are:

- `account-research`
- `contact-research`
- `call-prep`
- `compose-outreach`
- `prospect`
- `watchlist`
- `contact-actions`
- `manager-report`
- `roi-attribution`
- `weekly-prep-brief`

## Commands

Two complex workflows also have commands that the user invokes explicitly:

```
/generate-account-plan <company>
/weekly-brief [date range]
```

The first writes a strategic account plan with stakeholder mapping, engagement analysis, opportunities, risks and action items. The second generates a full weekly prep briefing, and it covers the next 7 days unless a date range is given.